**Questions about when vendor-ai-review stops to ask the user something**

The vendor-ai-review skill in Anthropic's ai-governance-legal plugin (anthropics/claude-for-legal) reviews vendor AI terms, but several conditions make it ask the user for something first.

**What does it read at the start?** It tells Claude to read the practice profile, the record of the team's positions kept at `~/.claude/plugins/config/claude-for-legal/ai-governance-legal/CLAUDE.md`, and confirm that the vendor governance positions are populated.

**What if the profile was never set up?** A profile that still contains `[PLACEHOLDER]` leads to an offer of two routes. One is `/ai-governance-legal:cold-start-interview`, which the skill describes as taking 2 minutes. The other is saying "provisional", which produces a review against generic defaults.

**Will it ask which matter the review is for?** It asks only when `## Matter workspaces` is enabled in the practice-level CLAUDE.md and no matter is active. The user then runs `/ai-governance-legal:matter-workspace switch <slug>` or says `practice-level`. With workspaces disabled, the default for in-house users, practice-level context applies. For an active matter, the skill has Claude load `matter.md`, save outputs under `~/.claude/plugins/config/claude-for-legal/ai-governance-legal/matters/<matter-slug>/`, and never read another matter's files unless `Cross-matter context` is `on`.

**What if no vendor terms were shared?** Claude is told to request the actual contract language.

**Is an acceptable use policy enough?** The skill says it is not. Such a policy sets out what the customer can't do with the vendor's AI, but it does not address training on the customer's data, the vendor's liability for AI errors, or notice of model changes. Claude is to ask for the service agreement or AI addendum.